**Another install name in MCP tunnel renewal commands**

Another install name takes the place of `mcp-tunnel` in each step and command when you renew your own server certificate on that install of a Claude Enterprise MCP tunnel. Without one, Helm commands use `values.yaml` and the name `mcp-tunnel`, unless a step says otherwise. The Helm instructions also serve installs managed with Argo CD or `kubectl apply`, including Kustomize, wherever the tool has no instructions of its own.